**Q: Can Claude give me my itinerary as a Word file? With pictures?**

Yes. Ask Claude for a Word document designed for mobile use and list what it should contain: day-by-day timing, addresses, alternatives when places are full, daily budget estimates and neighborhood context. Photos can be part of the same request. One wording is: "Include small thumbnail photos (160x120px) at key locations paired with clickable links to real photo galleries so I can preview places visually and browse full image sets." The 160x120px size is an example of a small thumbnail, and the links let you open fuller photo collections for each place on the travel itinerary.